Olu left Claude tending his GitLab merge request over lunch. It handled a maintainer's note but passed over one from a designer whose role is below Developer, and he wants to know the rule.

In Claude Code, the ongoing work that follows `/ship` or starts with `/steward` is called a watch. During a watch, Claude works on your own comments plus those of certain people, depending on the host:

- **GitHub**: people with write access, and Claude's bot on github.com
- **GitLab**: people with the Developer role or higher
- **Bitbucket**: default reviewers, and on Data Center, people who can push
- **Azure DevOps**: people that a branch policy names individually as required reviewers

The designer falls outside GitLab's group. Olu's own comments count, so he can restate the request himself. On bitbucket.org and Azure DevOps, Claude can skip teammates' comments, and in a private repository you can allow them.